Full-history uploads have grown heavy for a chip design assistant, and its engineer wants small requests back. The assistant left its message thread earlier because a circuit simulation, an async tool call, was still running at a `compaction` block.

Message threads are the beta Messages API feature (`thread` field, header `message-threads-2026-08-12`) that lets requests send only new messages. For a conversation using the `compact_20260112` edit, in the one form allowed on a thread, the return point is specific. A later `compaction` block must have a summary, and no call may be running at it. The simulation finishing is not enough by itself, so keep sending the conversation without `thread` until such a block arrives.

Then start the next thread from that block alone, using `"thread": {"type": "create"}` without the messages that preceded it.